An Inference hooks integration is an AI security server, meaning an HTTPS service that you build and Anthropic calls. Whenever a request is governed by Inference hooks, Anthropic sends that server a signed `POST` whose body carries the conversation transcript. The server examines the request and answers with a verdict, either allow or deny. Only Claude Enterprise organizations can use Inference hooks.